Over the years, the Claude Code settings that Olu maintains for a large manufacturer have grown past 1 MiB. When he tries to move the company to per-team settings, the request fails with `400` and everything stays as it was.

He is using the Claude Code Managed Settings API, in beta for Claude Enterprise organizations. Switching to `rbac_groups` mode through `POST /v1/organizations/claude_code/managed_settings/configuration`, with no RBAC Group settings and no default settings, tries to copy the organization settings into a new default. If that copy cannot be made, the request returns `400` and changes nothing.

When the organization settings cannot be read, are over 1 MiB or are not valid, setting the default settings first avoids the copy. Olu sets a default, then resends `{"mode": {"type": "rbac_groups"}}` with the header `anthropic-beta: ce-claude-code-managed-settings-2026-10-06`.